Before a planning meeting, the lead engineer at a freight-insurance startup needs to know whether her claims-intake agent can sign in to an MCP server as itself next sprint, with no stored secret. She wonders if sending a header is all it takes.

The header is only part of it. The feature she wants is workload authorization grants in Claude Managed Agents, which are in beta on the Claude API. Requests carry the Managed Agents beta header:

```
anthropic-beta: managed-agents-2026-04-01
```

Access is also granted per organization and only by request. Her company must submit the form at claude.com/form/workload-authorization-grants before it can use the feature. The practical order is to request access first, then create a vault and a `wag` credential, so the sprint plan should treat organization access as a prerequisite.